Accidental and intentional omissions are handled differently by the Anthropic Java SDK. Never calling the builder method for a required body parameter or property normally ends in an `IllegalStateException` from `build()`. A developer who really wants the Claude API request to lack that parameter calls the builder method anyway and gives it `JsonMissing.of()` (class `com.anthropic.core.JsonMissing`), an approach that works for only some required parameters.

```java
// messages never set: build() normally throws IllegalStateException
MessageCreateParams.builder()
    .maxTokens(1024L)
    .model(Model.CLAUDE_OPUS_5_6)
    .build();

// messages forcibly omitted
MessageCreateParams.builder()
    .maxTokens(1024L)
    .model(Model.CLAUDE_OPUS_5_6)
    .messages(JsonMissing.of())
    .build();
```